A model's identity and its capabilities travel together in a single Swift value when an app reaches Claude through Apple's Foundation Models framework. Writing `.opus5` selects the API model `claude-opus-5` and brings along what that model accepts. These compiled-in constants mirror the IDs used by the Claude API, and their type is `ClaudeModel`, part of the beta package Claude for Foundation Models. The value goes into the `name:` parameter next to your credential, called `auth` below:

```swift
ClaudeLanguageModel(name: .opus5, auth: auth)
```